You have just installed Claude Code, started it for the first time, and cannot find a feature you expected. This can happen with any feature that Anthropic switches on remotely instead of enabling it unconditionally in the installed build. Claude Code learns about these features by downloading feature flags from Anthropic, and the opening session after installation may lack a feature controlled that way. The name for it is a flag-gated feature, and the mechanism behind it is feature-flag fetching.